**`spring.ai.mcp.client.stdio.servers-configuration`**

`spring.ai.mcp.client.stdio.servers-configuration` is a property for Java applications that use the Spring AI MCP Client Boot Starter (`spring-ai-starter-mcp-client`). Pointing it at `claude_desktop_config.json`, the file where Claude for Desktop lists its Model Context Protocol (MCP) servers, reuses that existing configuration:

```properties
spring.ai.mcp.client.stdio.servers-configuration=file:PATH/TO/claude_desktop_config.json
```

When the client application starts, auto-configuration reads the file and automatically creates MCP clients from it.